Three agents power a language-practice chat app, built on Claude Opus 5, Claude Opus 4.8 and Claude Opus 4.6. To make conversation snappier, the developer tries the same change on all three, setting `speed` to `"fast"`, and gets three different outcomes.

The app runs on self-hosted Claude Managed Agents through a model gateway in the `anthropic-messages` format. With that gateway format, or with the `anthropic` provider, the server accepts fast mode by default for Claude Fable 5.2, Claude Opus 5.5 and Claude Opus 5. The Claude Opus 5 agent is on that list. Claude Opus 4.6 takes the setting but runs at standard speed, so nothing gets quicker. For Claude Opus 4.8 the server refuses the setting, as the Claude API does.

To speed up the other two agents, the developer moves them to a listed model and confirms that the provider serves it in fast mode.